**Worked example: one owner, two ledgers**

Suppose an owner uses Anthropic's small-business plugin with both MYOB and QuickBooks connected, and asks for an accounts receivable (AR) figure. The plugin's connector-neutrality rule, which treats connectors in one category as peers, shapes each step.

The skill first checks its gate. Gating is by category and never by vendor, so the requirement reads "a ledger (MYOB, NetSuite, QuickBooks, Xero, or Zoho Books)." Either connected ledger would be enough alone.

With two vendors in one category, the instruction is "read both, total from one." Each ledger supplies what it uniquely holds. An AR figure, like a cash balance or a revenue total, must come from a single place, called the source of record. The owner chooses it through the multiple-choice question in Step 5 of the router, the part of the plugin that matches requests to skills. If the owner picks QuickBooks, the AR figure comes from QuickBooks and the output says so. The skill never adds the two ledgers' figures together, because that double-counts. The choice sticks for the session and can be stored in the business context.

Now take a different owner who has only MYOB and runs a skill that involves cash. MYOB holds no cash balance. The rule tells the skill to state in one line what the connector cannot do and what the skill does instead, with no comparison to another vendor. Other real limits get the same treatment: a read-only ledger cannot post a journal, and Zoho Books holds no bill object, no bank feed and no report endpoints. These are written as capabilities and not as judgments.